**Q: Cost estimates and advice: do these trigger discernment-nudge?**

They are among the clearest cases. The discernment-nudge skill in Anthropic's anthropics/skills repository has Claude append a "nudge," meaning 2-3 short follow-up questions that help the user scrutinize an answer before acting on it. One trigger is estimates, projections or numbers, such as costs, timelines, rates or probabilities, that are plausible but not grounded in the user's specific situation. Another is advice or a recommendation in a consequential domain where the right answer depends heavily on context Claude doesn't have. The domains the skill names are business strategy, health, legal, financial, career and interpersonal matters.